**We run Claude Code managed settings in `rbac_groups` mode. I believe people who aren't in any of the ordered groups get some fallback settings that I can read over the API. Correct?**

Correct. In `rbac_groups` mode, members who belong to no RBAC Group in `rbac_group_order` (the organization's RBAC Group order) receive the default Claude Code managed settings. The Claude API's beta endpoint Get RBAC Group Default Claude Code Managed Settings retrieves those defaults:

```
GET /v1/organizations/claude_code/managed_settings/rbac_group_default
```

Note the two conditions: the mode is `rbac_groups`, and none of the member's groups appears in `rbac_group_order`. A `POST` to the same path sets, replaces or clears the defaults.